## A cut-off turn should not trigger a file write

Take a turn that stops with `max_tokens` while Claude is still producing a `write_file` input. If application code asks the streaming beta tool runner in the Claude API's Python SDK for the tool results of that turn, it is asking for the tools to be executed. The safe sequence leaves the loop first whenever `stop_reason` is neither `tool_use` nor `pause_turn`, so that the executing call is never reached for such a turn. That call is `runner.generate_tool_call_response()`.

```python
if message.stop_reason not in ("tool_use", "pause_turn"):
    break  # tools are not executed for this turn
result_turn = runner.generate_tool_call_response()
```